**Q: I'm wiring up the browser toolset. After each action, how do I tell Claude what my browser looks like now, and can I do it for failed actions as well?**

Put a `browser_state` block in the `content` array of your `tool_result`. In the Claude Messages API, this block reports the caller's browser state after a browser toolset member call. It gives the full inventory of open tabs, which tab is active, and any side effects, such as tabs opened and download state changes, in the optional `state_changes` array.

Failed actions don't qualify. The block is allowed only on a non-error result answering a browser toolset member `tool_use`, and at most one per `tool_result`. With no side effects to report, omit `state_changes` instead of sending an empty list.

```json
{"type": "browser_state", "tabs": []}
```